The Fast mode switch is a control for Claude Code on the web, listed as an addition in the Claude Code 2.1.281 changelog. It sits in the composer's model menu in cloud sessions. Two conditions must both hold for it to appear: the user's plan includes fast mode, and the selected model supports it.